**Q: Our sales lead says that with Backstory added, we could ask Claude which deals in the pipeline look shaky. Is she right?**

She is. Pipeline risk is one of three subjects that the Backstory plugin's listing in the Claude marketplace names as things to ask about. The other two are stakeholder engagement and next steps. The listing puts it in one line: "Ask about pipeline risk, stakeholder engagement, or next steps." These questions concern your deals and accounts, since Backstory connects Claude to a team's deal and account history, including emails, meetings, calls, and CRM records.